**My bash `if` compares Claude's stop reason to `end_turn` and never matches, although the value looks correct when I echo it. Ideas?**

Check whether your `jq` command has the `-r` flag. Without it, a string value from a Claude API response keeps its surrounding JSON quotes, so the variable holds `"end_turn"` with the quote characters included and the comparison fails. The `-r` flag strips those quotes. With the Messages API reply saved in `$response`, this gives you the bare value:

```bash
stop_reason=$(echo "$response" | jq -r '.stop_reason')
```

The same flag applies to other string fields, such as the `text` of a content block.